# Rollout checklist for server-side fallback

Run these checks before turning on server-side fallback, the feature that has the API retry a refused request on another Claude model through the `fallbacks` field.

- [ ] **The platform offers it.** It is a beta on the Claude API and a beta on Claude Models on Google Cloud (Anthropic managed). Where a platform doesn't take the field, use client-side fallback.
- [ ] **The model is supported.** The list is `claude-opus-5`, `claude-opus-5-5`, `claude-opus-5-6`, `claude-sonnet-5-5`, `claude-sonnet-5-6`, `claude-fable-5`, `claude-fable-5-1`, `claude-fable-5-2`, `claude-mythos-5-1` and `claude-mythos-5-2`.
- [ ] **Requests to models without fallbacks omit the list.** Claude Haiku 5.5 has no fallback models. Listing some for it returns a 400 saying that the model does not support the `fallbacks` parameter. Drop the field for those calls and retry in the client.
- [ ] **The beta header is present.** Send `server-side-fallback-2026-07-01`.
- [ ] **The beta version matches the value.** `"default"` fails under `server-side-fallback-2026-06-01`. Move to the `2026-07-01` beta or send a list of entries.

Two of the 400 `invalid_request_error` messages each have a pair of causes:

| Message | First cause and fix | Second cause and fix |
|---|---|---|
| `fallbacks: Extra inputs are not permitted` | No accepted `server-side-fallback` beta was sent; add the header | The platform doesn't accept the field; use client-side fallback |
| `fallbacks: Input should be a valid array` | `"default"` was paired with the `2026-06-01` beta; upgrade or use a list | The value is some other string; send `"default"` or a list |